Partial denials need rewriting ahead of a rollback of self-hosted Claude Managed Agents to 0.18.0 or an older release. Those versions never ask about a piece of a resource; each question names an entire one, such as a full memory store. A rule aimed at only a portion should therefore be widened to cover everything in that resource. Make the change in your own authorization service before the rollback begins.